Get Workspace, Update Workspace and List Workspaces each handle a Claude Platform organization's default workspace in a specific way. Get Workspace accepts its `wrkspc_` ID. Update Workspace accepts that ID as well, but rejects a new name, since the default workspace cannot be renamed. List Workspaces leaves the default workspace out of its results unless the request passes `include_default=true`.